At a travel-booking startup, an intern's experiment with rewriting hotel descriptions swallowed so much Claude API capacity that the customer chat began returning 429 errors. The lead developer's first idea is a shared calendar where teams reserve time for heavy jobs.

The Claude API offers a direct control. Limits are enforced for the organization as a whole, and the organization can also set its own spend limits and rate limits for each workspace. She can place a lower rate limit and a spend limit on the workspace used for experiments, which protects the chat's workspace from overuse by its neighbor.

Workspace limits only work downward: they can't raise the organization's limits, so a large number on the chat workspace creates no extra capacity. Per-workspace rate limit configuration is not available on Claude Platform on AWS.